**Paying three times for one paragraph in a search tool result**

A search tool that splits a question into three sub-queries and prints three lists may send Claude the same paragraph three times, each copy billed as input on the Claude API. First measure whether such repeats are a meaningful share of input tokens; if they are minor, change nothing. Otherwise emit one copy, note beside it which queries found it, and preserve its citation label. Do not rewrite results already delivered in previous turns. This is deduplication of passages within one search result.